# Code review: a `PreToolUse` hook in the TypeScript Agent SDK

The submitted change checks tool calls with `evaluate`, the team's own function, which returns `Promise<HookJSONOutput>`.

```typescript
const check = (input: PreToolUseHookInput, toolUseID: string) =>
  evaluate(input.tool_name, input.tool_input);

const config: HookCallbackMatcher = {
  hooks: check,
  timeout: 30000,
  onFailure: true,
};
```

**1. The signature is narrower than `HookCallback`.** The SDK's callback type takes `input: HookInput` (the union of all hook inputs), `toolUseID: string | undefined` and `options: { signal: AbortSignal }`, and it returns `Promise<HookJSONOutput>`. Accept the union and narrow it on `hook_event_name`.

**2. `hooks` must be an array.** `HookCallbackMatcher`, the hook configuration object, requires `hooks: HookCallback[]`. Leaving out `matcher` is fine, since that string is optional.

**3. `timeout` is in seconds.** The value 30000 looks like milliseconds. The optional timeout covers all hooks in this matcher, so write 30.

**4. `onFailure` is not a boolean.** It accepts `"continue"` or `"block"`. The author wants the action stopped when the callback fails, and `"block"` does that.

**5. `tool_input` is `unknown`.** `PreToolUseHookInput` extends `BaseHookInput` with `hook_event_name: "PreToolUse"`, the strings `tool_name` and `tool_use_id`, `tool_input: unknown`, and an optional `mcp_server` (Agent SDK v0.3.274 or later). `evaluate` has to check the input's shape before reading it.

```typescript
const check: HookCallback = async (input, toolUseID, { signal }) => {
  if (input.hook_event_name !== "PreToolUse") throw new Error("wrong event");
  return evaluate(input.tool_name, input.tool_input);
};

const config: HookCallbackMatcher = {
  hooks: [check],
  timeout: 30,
  onFailure: "block",
};
```